**Installing an exact plugin version from a Claude Code marketplace**

A marketplace entry that had to install one exact version of a plugin could do so from January 20, 2026, when Claude Code 2.1.14 added support for pinning plugins to specific git commit SHAs. Finding a plugin among those already installed also got easier in that version. Typing a name or words from a description narrowed the results through the new search on the installed plugins list.